**Q: Hi all! I wrote a little helper that fixes typos in stored conversation history before each request. First call to Claude Opus 5.6 works, later ones sometimes fail with a 400. Coincidence?**

Probably not, if your requests also return thinking blocks to the model. An application that sends thinking blocks back to Claude Opus 5.6 (`claude-opus-5-6`) can receive a 400 error once it has edited earlier turns of the conversation, and your typo helper edits earlier turns. Adaptive thinking, where the model decides how much to think, is always on for Claude Opus 5.6. To test the theory, switch the helper off and resend the history unchanged. The reasoning behind this error is laid out under "Preserved thinking" at https://platform.claude.com/docs/en/build-with-claude/preserved-thinking.